Lena has inherited a Python Model Context Protocol (MCP) server from a teammate who moved to another project. Before reading all of the code, she would like to look around a running copy and see what kinds of things it offers.

The MCP Inspector, the browser-based tool included with the Python MCP SDK, gives her that view. She activates the project's Python environment, runs `mcp dev mcp_server.py`, and opens the printed URL. In Inspector version 1, clicking "Connect" brought up a navigation bar with sections for Resources, Prompts, Tools and other server capabilities. That layout is described for version 1. The `mcp dev` command now starts version 2, which needs Node.js 22.19 or later, and there Lena turns on the switch on her server's card instead of clicking "Connect".